Mei, a data analyst, approved her Zoom app a moment ago and is now holding a short value copied from her browser's address bar, unsure how to turn it into something usable. That value is the OAuth authorization code, and the partner-built Zoom plugin's OAuth guide in Anthropic's knowledge-work-plugins repository shows how to exchange it for tokens with a POST request:

```bash
curl -X POST https://zoom.us/oauth/token \
  -u "CLIENT_ID:CLIENT_SECRET" \
  -d "grant_type=authorization_code&code=CODE&redirect_uri=REDIRECT_URI"
```

She substitutes the client ID and client secret noted when the General app was created, the copied code for `CODE`, and the app's redirect URL for `REDIRECT_URI`. The response includes an `access_token` and a `refresh_token`, and she stores both. The access token is the bearer token that the plugin's bundled Zoom MCP connector passes.